While wiring up keyless build access for a board-game rules assistant, an engineer reads Python code that nests two resources under a shared parent. He guesses that the URL nests the same way, puts a slash where an underscore belongs, and his curl request goes to the wrong path.

The resources belong to workload identity federation (WIF), in which a workload exchanges an identity token (a JWT) for Claude Platform access. In the Admin API, the SDK groups them under `client.beta.organization.federation`, while the REST paths are flat:

| Resource | Python accessor | REST path |
| --- | --- | --- |
| Federation issuers | `client.beta.organization.federation.issuers` | `/v1/organizations/federation_issuers` |
| Federation rules | `client.beta.organization.federation.rules` | `/v1/organizations/federation_rules` |

Each supports `create`, `list` and `archive`. Both are OAuth-only: they reject API keys and need an `org:admin` bearer token. A curl request also needs an `anthropic-version` header, for example `2026-10-21`.